**Troubleshooting a RAG Retriever: Missed Context and Input Errors**

These entries concern the Python retrieval pipeline in the Claude Academy course on Claude with Google Cloud's Vertex AI, where a `Retriever` class wraps several search indexes for retrieval-augmented generation (RAG).

**Symptom: a question about an incident ID returns weak supporting results.**
The course tested the query "what happened with INC-2023-Q4-011?". Vector search alone returned Section 10 (Cybersecurity Analysis) at distance 0.634, then Section 3 (Financial Analysis) at 0.809.

*Fix:* Combine semantic search (vector embeddings) with lexical search (BM25) in one pipeline, which adds exact keyword matching to semantic understanding. Hybrid search did much better on the same query. It ranked Section 10, the actual incident report, first; Section 2 (Software Engineering), which is relevant context, second; and Section 5 (Legal Developments), less relevant but still related, third.

**Symptom: merged scores look small.**
The hybrid run produced scores of about 0.0325, 0.0320 and 0.0308. These are Reciprocal Rank Fusion scores, computed as `RRF_score(d) = Σ(1 / (k + rank_i(d)))`, where `rank_i(d)` is document d's rank in the i-th search result. With the constant `k` at its typical value of 60, each term is a small fraction. Read the scores relative to one another: higher means more relevant.

**Symptom: the `Retriever` raises an error.**
The notebook version checks its inputs. Its search signature is `search(self, query_text, k=1, k_rrf=60)`. Look for one of four causes:
- No indexes were provided.
- The query text is not a string.
- `k` is zero or negative.
- `k_rrf` is negative.